**`config.packages` in a Get Environment response**

`config.packages` lists packages by package manager in the sample response of the Claude API's beta Get Environment endpoint. The object has `"type": "packages"` and six arrays, one each for `apt`, `cargo`, `gem`, `go`, `npm` and `pip`. In the sample, only `pip` has entries, and the other five arrays are empty:

```json
"packages": {
  "apt": [],
  "cargo": [],
  "gem": [],
  "go": [],
  "npm": [],
  "pip": [
    "pandas",
    "numpy"
  ],
  "type": "packages"
}
```